The Deel plugin for Claude includes tools that concern the organization, its people and access. Its listing in the Claude marketplace shows these:

- `get_current_organization`
- `get_custom_field_from_people_by_id`
- `create_worker_access_token`

Judging by the names, the first retrieves the current organization, the second retrieves a custom field from people data by ID, and the third creates a worker access token. The plugin connects Claude to a user's Deel account.